"What do I actually put on these boxes so they can log in?" asks the administrator at a surveying firm. The firm's agent tidies drone-flight logs on servers in its own office, and its Claude access is bought through AWS Marketplace.

Those servers are self-hosted Managed Agents workers on Claude Platform on AWS, Anthropic's own service reached through AWS infrastructure. A worker there has two kinds of credential to choose from. One is IAM with SigV4, the AWS request-signing scheme. The other is an API key from the AWS Console. Alongside the credential goes a managed policy named `AnthropicSelfHostedEnvironmentAccess`.

One credential is ruled out: environment keys generated in the Console do not work against the AWS endpoint. The administrator should therefore provision IAM/SigV4 or an AWS-Console API key, add the managed policy, and leave environment keys out of the setup.